**Does Claude Managed Agents have anything like background tool calls? One of our data exports is slow, and the chat is dead the whole time it runs.**

It does, and the feature is called async tools. Ordinarily a slow tool can leave the agent silent for minutes, with users unable to ask it anything until the tool returns. In a session with async tools, the agent can carry on with other work and reply to messages while its tool calls are still in progress. It issues those calls from short scripts that it writes itself. You enable the feature when you create the session, and your client then answers each tool call when that call's event arrives. Claude Managed Agents is in beta, under the beta header `managed-agents-2026-04-01`.